# Troubleshooting: a Claude dream ended without completing

This entry covers the Claude API's Dreams API, which is in beta (`anthropic-beta: dreaming-2026-04-21`) and in research preview. A dream is an asynchronous job that reorganizes a memory store using past sessions.

## Where to look

The dream object, which `POST /v1/dreams` returns with HTTP 200, contains `id`, `archived_at`, `created_at`, `ended_at`, `error`, `inputs`, `instructions`, `model`, `output_behavior`, `outputs`, `session_id`, `status`, `type` (set to `"dream"`), and `usage`. For an early stop, inspect `status`, `error`, `outputs` and `usage` on the polled dream.

## Symptom: `status` is `failed`

An error stopped the dream. The `error` field explains it with a `type` code, such as `timeout` or `internal_error`, and a readable `message`. When `outputs` names a memory store, that store retains whatever the dream had written up to the failure. An empty `outputs` means the dream failed before recording a store.

## Symptom: `status` is `canceled` and `error` is `null`

A cancel request reached the dream before it could complete or fail. The `null` is expected, since `error` is filled only for `failed` dreams. Any memory store listed in `outputs` keeps the content that the dream wrote.

## Symptom: token counts moved after the dream stopped

Check which final status the dream has. The `usage` object (`BetaDreamUsage`) stops changing once the status is `completed` or `failed`. Cancellation is the exception: counts can continue to change after a cancel, so numbers captured when `canceled` first appeared may be out of date.

## Symptom: the original memory store has partial changes

With `output_behavior` set to `update_existing`, the output store is the input store, so writes from a failed or canceled dream remain in it. The default, `create_new`, leaves the input store unchanged.